An admin screen for a game studio's dialogue generator has a dropdown of backup models, filled from a list someone typed by hand. Certain choices make requests fail with a 400 `invalid_request_error` calling the entry "not a valid fallback target."

The Claude API can supply the real list. Server-side fallback, the beta feature that retries a refused request on another model, accepts only permitted targets in `fallbacks`. Retrieve the requested model with the `server-side-fallback-2026-07-01` beta and read its `allowed_fallback_models` field:

```text
GET /v1/models/claude-opus-5-6
```

Fill the dropdown from that field, looking it up again for each requested model. An entry is rejected if it names a model outside the list, the requested model itself, or a model you can't access. Some models, such as Claude Haiku 5.5, have no fallback models; for those, remove `fallbacks` and retry in the client.